While tidying her laptop, a data analyst named Priscilla remembers that spare copies of her Claude Code configuration used to sit at the top of her home folder, among her own files. After an update she goes looking for one in the usual place and wonders where Claude Code keeps them.

Claude Code 2.1.47 (February 18, 2026) moved config backup files from the home directory root to `~/.claude/backups/`. The stated reason was to reduce home directory clutter. From that version the place to look was the `backups` folder inside `~/.claude`, which she can list from a terminal:

```
ls ~/.claude/backups/
```

If Priscilla has a cleanup script or a note that points at the home directory root for these backups, it should point at `~/.claude/backups/` for version 2.1.47.